The concierge bot of a cruise line runs on Claude Sonnet 5. Its roadmap has three items: new standing guidance when the ship reaches a port, an excursion-booking function that appears only then, and one-turn notes such as a weather warning.

Those items map to mid-conversation system messages, mid-conversation tool changes (beta) and turn-scoped system messages that use `clear_at` (beta). Claude Sonnet 5 supports none of them, so the model has to change first.

All three features work with the same models:

- Claude Opus 4.8, Opus 5, Opus 5.5 and Opus 5.6
- Claude Sonnet 5.5 and Sonnet 5.6
- Claude Haiku 5.5
- Claude Fable 5, Fable 5.1 and Fable 5.2
- Claude Mythos 5, Mythos 5.1 and Mythos 5.2

Staying in the Sonnet family means Claude Sonnet 5.5 or Sonnet 5.6. Amazon Bedrock's InvokeModel and Converse APIs add limits of their own.